**Why is the quote writer handing off its work?**

A solar installer wants one agent to draft each roof quote from start to finish, with a stronger model available for guidance. In testing, the agent passes pieces of the job to other agents that nobody created.

The cause is a pair of defaults in Claude Managed Agents (beta). Under `"type": "multiagent_20261001"`, both `subagents` (delegation, including to inline agents that the agent defines itself) and `workflows` (background programs that run many agents) are enabled unless turned off. A block that sets only `advisor` leaves both on. With the Python SDK, disable them explicitly:

```python
agent = client.beta.agents.create(
    name="Quote writer",
    model="claude-sonnet-5",
    system="You draft solar installation quotes. Consult the advisor before choosing a panel layout.",
    multiagent={
        "type": "multiagent_20261001",
        "advisor": {"type": "enabled", "model": "claude-opus-5-6"},
        "subagents": {"type": "disabled"},
        "workflows": {"type": "disabled"},
    },
)
```

The agent now does all the work itself and can still consult its advisor. Amazon Bedrock doesn't offer this type or advisor models.